**Troubleshooting: `hillclimb` finished and adopted no changes**

*Symptom.* You ran the Claude API skill's `hillclimb` command, which measures candidate changes to effort, model or prompt on an evaluation set. It ended on the configuration you started with.

*Is this a failure?* Not necessarily, since Anthropic has recorded the same outcome. Its second search on the tau2-bench retail benchmark began from Claude Sonnet 5 at default effort with prompt caching on, at $0.062 USD a task and 79.5% on the 57 held-out tasks. It kept nothing after about 19 evaluation runs and $120 USD.

*Cause 1: candidates missed the thresholds.* That search required 45 of 57 passes (78.9%) and a 15% cost reduction. Effort at `low`, two prompt edits, and both together each scored 77.2% and saved between 10% and 14%, so they failed on accuracy and on cost.

*Cause 2: a gain disappeared on rerun.* A prompt edit aimed at accuracy scored 79.8% over two runs, dropped to 73.7% over three fresh runs, and was reverted. A different edit in Anthropic's first search followed the same pattern, 79.8% and then 74.3%. Two runs can be too few when identical runs of a starting configuration differ by up to 5 tasks in 57, as they did there.

*What to check.* Compare each rejected candidate's score and saving with the floor and the gate, and look at how far your baseline's own runs spread.

*Before running again.* The command asks four questions and presents a plan, and it spends nothing until you approve. Since a search that keeps nothing still costs money, use that pause to decide whether the spend is justified.